`allow`, as a tool `permission` in the Claude Desktop on 3P key `orgPluginSettings`, has a narrow effect on a plugin MCP server that Claude Code runs: it removes the approval prompt only in the Claude tab, in Manual mode. It covers that name in every plugin from `allowedPluginMarketplaces` (the configured plugin marketplaces), at any address that `allowedPluginMcpServers` admits. A wildcard `ask` or `blocked` outranks it. Users are still asked in Code, and also where a device's own Claude Code settings replace the plugin server lists.